An open-source chat widget is installed by many companies, each with its own Claude API organization. One bug report says replies sometimes fail with status `400`, and the maintainer cannot reproduce it. The reporter mentions having zero data retention (ZDR).

The widget sends `thread` on `/v1/messages`, which uses message threads, a feature that is not ZDR eligible. Under Legacy ZDR and under Enterprise Frontier Safeguards (EFS ZDR, in beta), the API blocks some requests that include `thread` and returns a `400` `thread_unsupported_request` error.

The remedy is to send the full conversation without `thread`. The maintainer can keep the history in the widget and resend it whole when that error appears, or add a setting that omits `thread`. Using message threads does not affect an organization's use of other ZDR-eligible features.